`message.content.first.text` looked like a handy shortcut to the developer of a wedding-seating planner, until the Ruby app crashed with NoMethodError while reading a reply from Claude Opus 5.6.

The shortcut assumes that the first entry of the reply is prose. In the Anthropic Ruby SDK, `message.content` is an array of content blocks that can belong to different classes, including TextBlock, ThinkingBlock and ToolUseBlock. Only a TextBlock answers `.text`; calling it on any other entry raises NoMethodError. Claude Opus 5.6 always has thinking on, so code for that model should be ready for blocks other than text.

The safe pattern checks each block's type, which is a Symbol, before reading from it:

```ruby
message = client.messages.create(
  model: :"claude-opus-5-6",
  max_tokens: 16000,
  messages: [{ role: "user", content: "Seat 40 guests at 5 tables of 8." }]
)

message.content.each do |block|
  puts block.text if block.type == :text
end
```